# Briefing: The Claude apps gateway

**What was announced.** An entry in Anthropic's changelog on claude.com, titled "Manage Claude Code deployments on your cloud provider with the Claude apps gateway," announced that the gateway is now available. The entry is listed under the department "IT and admins" and the account type "API."

**What it is.** The Claude apps gateway is a control plane, meaning a central layer from which a deployment is managed. It is self-hosted, so the organization runs it itself. It serves organizations that run Claude Code on any of three cloud providers:

- Amazon Bedrock
- Google Cloud
- Microsoft Foundry

**What it adds.** Anthropic names four capabilities for Claude Code deployments:

1. Corporate SSO login. SSO stands for single sign-on, in which people sign in with their company identity.
2. Centrally enforced policy.
3. Role-based access.
4. Per-user cost attribution, which Anthropic's one-line summary calls "per-user cost tracking."

**What it runs on.** The gateway is a single stateless container on Linux, and a PostgreSQL database backs it. An administrator planning to host it therefore has two components to account for: the one container and the database behind it.

**In one sentence.** Anthropic summarizes the product this way: "The self-hosted Claude apps gateway adds SSO login, central policy, role-based access, and per-user cost tracking."